Literature reviews, market and competitor analyses, due diligence and detailed comparisons can all call for more than one search. For work of that kind, the Keenable plugin in the Claude marketplace offers a skill that gathers material from several web sources through Keenable and writes it up as one synthesized, cited answer. The skill is called `keenable-deep-research`.